**Q: Simplest CLI way to have one box pull jobs for my self-hosted Managed Agents environment and run them?**

Use `ant beta:worker poll`. This `ant` CLI command for Claude Managed Agents (beta) claims work items from the queue of your `self_hosted` environment and runs each session in process, inside the polling worker itself.

```bash
ant beta:worker poll \
  --environment-id "$ANTHROPIC_ENVIRONMENT_ID" \
  --environment-key "$ANTHROPIC_ENVIRONMENT_KEY"
```

The command has a second mode. When you add `--on-work` with a script, the poller still claims the work items, but it calls your script for each one and no longer runs the session's tools in process.

```bash
ant beta:worker poll --on-work ./handle-work.sh
```

The second example reads the environment ID and key from those two environment variables.